**Dating each row of a Claude usage report**

When turning Anthropic's messages usage report into rows, the date for a row comes from the time bucket that contains it. The Admin API endpoint `usage_report/messages` nests its output in two levels: an outer list of time buckets, and inside each bucket a list of usage entries. The outer list is named `data` and the inner one `results`. The bucket's start timestamp is the field `starting_at`, and in Python the expression `bucket["starting_at"][:10]` cuts it down to the date portion.